**Glossary: thinking blocks in a multi-turn Claude API conversation**

**Thinking block.** A piece of a Claude response that holds the reasoning done before the answer. An application sends these blocks back with the history and does not have to remove any of them, because every model has a default for which ones stay in context.

**Turn in progress.** The turn Claude is currently working on, which can span several requests when tools are involved. Thinking from its earlier requests occupies the context window and is billed as input.

**Kept block.** Thinking from an earlier turn on a model that retains it, such as Claude Opus 5.6. It takes up context window space and is billed as input.

**Stripped block.** Earlier-turn thinking that the model removes. It uses no context and is not billed. Claude Haiku 4.5 strips by default, and so do Claude Sonnet 4.5, Claude Opus 4.1, Claude Opus 4 and Claude Sonnet 4 on the platforms that still serve them. The trigger is a user message that isn't a tool result.

**Dropped block.** A block lost for another reason: the application switched Claude models or edited the history. The preserved thinking rules decide those cases.

**Thinking block clearing.** The feature that overrides a model's default in either direction, toward keeping more or keeping less. Progress updates are covered by it as well.

**Cache breakpoint.** A position in the prompt marked with `cache_control` for prompt caching. A thinking block can't hold that marker, so it enters the cache as part of the content ahead of a later breakpoint. Reading it from the cache counts as input tokens, although the developer never sees it again.